`createStream` and `MessageAccumulator` work together in the Anthropic PHP SDK (v0.5.0+) to stream a Claude API request that offers tools. The first sends the request with `tools: $tools`, where `$tools` holds the application's tools. The second gathers the events, reports whether the stream finished and returns the final message, from which the output token count is printed. Any tool input in that message needs validation before the tool runs, because invalid JSON comes back empty.

```php
use Anthropic\Lib\Streaming\MessageAccumulator;

$stream = $client->messages->createStream(
    model: 'claude-opus-5-6',
    maxTokens: 64000,
    tools: $tools,
    messages: [['role' => 'user', 'content' => 'Check the stock level of item A-100']],
);

$accumulator = MessageAccumulator::forMessages();
foreach ($stream as $event) {
    $accumulator->accumulate($event);
}
if (!$accumulator->isComplete()) {
    throw new RuntimeException('The stream ended early');
}

$message = $accumulator->message();
echo $message->usage->outputTokens, "\n";
```